Template Compliance is a group of checks in the Final Quality Checklist, which the pitch-deck skill in Anthropic's anthropics/financial-services repository applies before delivering a populated investment banking PowerPoint template. It confirms that formatting matches the template's style in colors and fonts, that the logo is present and correctly positioned, and that production formatting is applied. Production formatting here means dark text on a light background for main content.